To change a rate limit on a workspace with the Anthropic Go SDK (anthropic-sdk-go), pass the rate limit ID, not the workspace ID, as the string that follows the context. After it comes an `anthropic.OrganizationWorkspaceRateLimitUpdateParams` value, called `params` below. The request is a POST to /v1/organizations/workspaces/{workspace_id}/rate_limits/{rate_limit_id}, the result is an `*anthropic.WorkspaceRateLimit` with an `error`, and the method's name is `client.Organization.Workspaces.RateLimits.Update`.

```go
limit, err := client.Organization.Workspaces.RateLimits.Update(ctx, rateLimitID, params)
```